`actor.type`, and not the value of `actor.service`, is how a SIEM (security information and event management) rule should identify automatic changes in Security posture activities from the Compliance API Activity Feed. New values can appear in these activities' fields. For the same reason, do not drop an activity whose `control`, `action`, or `status` value a rule does not list: a new `action` value can record an acceptance.